A fund administrator wants to show a portfolio manager every transaction in the wallets nobody has grouped yet, and separately the dealings with one outside address that was never saved as a contact.

The tres-ledger-link skill in the TRES Finance plugin for Claude Code lists five comma-joined parameters for wallets and counterparties in a TRES Finance ledger URL. `internalAccounts` takes numeric database IDs of wallets the organization owns. `tags` takes wallet group IDs, or `no-label` for unlabeled ones. `thirdPartyAccounts` takes the raw address string of an external account, the sender or receiver identifier on a sub-transaction, which is not necessarily a named contact in the system. `customNameLabelTags` takes contact group IDs, and `addresses` takes raw unidentified address strings.

The ungrouped wallets need this:

```
?tags=no-label
```

The outside address fits `thirdPartyAccounts`.